**Q: What checks does datapack-builder run on the normalized data before the workbook gets built?**

Step 2.5, "Verify data integrity", closes the normalization phase of the datapack-builder skill, which belongs to the investment-banking plugin in Anthropic's financial-services repository. It gives Claude five tasks. Claude confirms with formulas that subtotals sum correctly, verifies that the balance sheet balances (Assets = Liabilities + Equity), and checks that cash flow ties to the changes in the balance sheet. It also cross-checks numbers across tabs for consistency. The fifth task covers anything that fails to match: Claude is told to flag discrepancies for investigation.